**Migration note: carrying a pilot from Docker Compose to Kubernetes**

A team piloted self-hosted Claude Managed Agents on Docker Compose and is moving to the server Helm chart. One limit can change in the move even though nobody edits it: the event read limit, meaning the most bytes of one thread's events that the server loads into memory. A turn that reads a larger thread ends its session.

**Why it shifts.** The setting is `limits.max_event_read_bytes` (`CMA_LIMITS__MAX_EVENT_READ_BYTES`). Its default of `0` doesn't remove the cap. It tells the server to derive the cap from the container's memory limit, and the two deployments start from different memory defaults.

| Memory limit | Where it comes from | Read limit |
| --- | --- | --- |
| None | Default for the Compose `cma-server` container | 512 MiB |
| 6 GiB | Default of `server.resources.limits.memory` in the chart | 1 GiB |
| 10 GiB | A raised limit | 2 GiB |

With defaults on both sides, the move doubles the read limit. If the pilot had already given `cma-server` 10 GiB in `docker-compose.yml`, the chart's default halves it.

**What to do.**

- Record the pilot's value from the `event read limit` line of its startup log.
- If Kubernetes needs more, raise `server.resources.limits.memory`, raise `server.goMemLimit` too if you set it, and apply the change.
- Read the same log line on the new servers to confirm the value in effect.

**What to avoid.** Don't close a gap by writing a bigger number into `limits.max_event_read_bytes`. A higher setting with the same memory can make the server run out of memory. Longer sessions call for a higher memory limit.